Keeping Claude inference inside the United States on Microsoft Foundry calls for the US Data Zone Standard deployment type. This is open to deployments that use the Hosted on Azure option; the Hosted on Anthropic option offers only Global Standard. To create one in the new Foundry portal, open the deployment's custom settings and choose **Data Zone** in place of **Global** under **Region scope**.